**Q: The ip-legal plugin lists patents as a practice area, so it can draft my patent claims, right?**

No. Claim drafting is excluded; the interview's own note reads "Not claim drafting — this plugin doesn't go there." Part 1 of the cold-start interview for the ip-legal plugin, in Anthropic's claude-for-legal repository, describes the areas you can pick like this:

- **Trademark:** clearance, prosecution, enforcement, brand watch
- **Patent:** FTO (freedom to operate), infringement triage, portfolio maintenance
- **Copyright:** registration, DMCA, licensing, fair use triage
- **Trade secret:** classification, misappropriation response, policy
- **Open source:** license compliance, copyleft obligations, outbound OSS
- **All of the above**